"Any Claude model can pick up where another left off" is the assumption behind the routing table of a greenhouse irrigation advisor. Its author plans to send each grower's question to whichever model is convenient and expects earlier reasoning to carry over every time.

On the Claude API, that depends on the pair of models. Preserved thinking runs a model check on each replayed `thinking` block, the block holding earlier reasoning. A block can be read by the model that produced it or by one of a fixed set of other models. Readability is not always mutual: Claude Fable 5.1 reads blocks from Claude Opus 5 and Claude Fable 5, while those two cannot read Claude Fable 5.1's blocks. As of 2026-09-03, an unreadable block is dropped from that request rather than rejected. Anthropic's Preserved thinking page lists the pairs under "Which model switches keep the reasoning on the Claude API".